Noor leads a small testing team and spends her day in several quality tools from the same vendor. She also uses Claude, and she wants to know whether the two can be linked so that Claude has a route to those tools.

Her vendor is SmartBear, and the Claude marketplace on claude.com lists a plugin called SmartBear. The plugin connects Claude to SmartBear tools, and it makes that connection through the SmartBear MCP server. That server is the piece that sits between Claude and the tools.

To get it, Noor opens the listing at https://claude.com/marketplace/plugins/smartbear and selects "Add to Claude", which opens in a new tab. The tools named on the listing include BugSnag, Zephyr and Reflect, among others.